# A conversation about a grading job on Claude Opus 4.7

Two engineers were looking at a job that sends 40 student essays to the Claude API, each behind the same rubric. They had enabled prompt caching so that the rubric would be processed once and read cheaply afterward.

**Priya:** Nothing failed, but `cache_creation_input_tokens` and `cache_read_input_tokens` are 0 on every response.

**Tomas:** Then nothing was cached. The API raises no error when a marked prompt is under the model's minimum length. It processes the prompt uncached. How long is it?

**Priya:** About 1,900 tokens. It cached fine in my trial on Claude Sonnet 4.6.

**Tomas:** Claude Sonnet 4.6 has a minimum of 1,024 tokens, the same as Claude Sonnet 5, Claude Opus 4.8 and Claude Opus 4.1, which is retired on Anthropic-operated platforms. Claude Opus 4.7 needs 2,048, as does Claude Mythos Preview. Claude Opus 4.6 and Claude Haiku 4.5 need 4,096, and so does Claude Opus 4.5, now deprecated on those platforms.

**Priya:** We are roughly 150 tokens short. Adding text to save money sounds backward.

**Tomas:** A cache read is much cheaper than uncached input, so a longer prompt that gets reused often can cost less overall. Add a sample graded answer to the rubric.

**Priya:** After that I can launch all 40 at once?

**Tomas:** Not if you want hits. An entry becomes available only after the first response starts. Send one essay, wait for that response, and then release the other 39.